Thinking `display: "summarized"` makes Claude Sonnet 5.6 return two things in the Messages API: summaries of its reasoning and the progress updates it writes between tool calls. Claude Sonnet 4.6, Sonnet 4.5, Sonnet 4 and Haiku 4.5 use this value by default. Claude Sonnet 5.6 does not, and its `thinking` blocks hold a signature with no text until the setting is requested. Code coming from any of those four models has to name the value itself, as in this Python SDK call:

```python
client.messages.create(
    model="claude-sonnet-5-6",
    max_tokens=16000,
    thinking={"type": "adaptive", "display": "summarized"},
    output_config={"effort": "medium"},
    messages=[{"role": "user", "content": "..."}],
)
```